**`messages.append` for a second question (Claude API, Python SDK)**

`messages.append({"role": "user", "content": question})` is the step that begins every turn of a Claude agent with thinking, whether it is the first or a later one. By the second question, the list holds the earlier thinking blocks and tool results. No request setting changes and the tool loop is reused as written. With past results in view, Claude can skip lookups it has already made, as Anthropic's illustrative `claude-opus-5-6` inventory agent does with a supplier record.

```python
messages.append({"role": "user", "content": "How about MUG-9? Can both share one order?"})
```